**Q: What's a `file_id`? I keep seeing it in Claude API discussions and don't know where it comes from.**

It comes from the Files API on Claude Platform. You upload a file one time, and in later requests you refer to it by its `file_id` instead of sending the file again. A style guide that twenty different requests depend on needs one upload, and each request then points to the same identifier.

The Files API also handles output. When skills (Claude's reusable packages of instructions and optional scripts) or the code execution tool create files, you download them through this API, for instance a chart generated during a data analysis.